**Thinking summary shows up late when streaming Claude Sonnet 5.6 or Opus 5.6**

*I've streamed plenty from the Claude API and expected the thinking summary to trickle in while the model reasons. With `thinking={"type": "adaptive", "display": "summarized"}` on Claude Opus 5.6 in Python, I see nothing for a while and then the summary appears. Is my loop buffering?*

That timing is how the model delivers summaries. On Claude Opus 5.6 and Claude Sonnet 5.6, a thinking summary arrives only once its thinking block has finished, so no summary text is available for a block still in progress. Your handler can keep reading `event.delta.thinking` from `thinking_delta` deltas. To show activity in the meantime, print a label such as "[Thinking...]" on the `content_block_start` event whose `event.content_block.type` is `"thinking"`.